# Worked example: checking four models for thinking titles on `bedrock-runtime`

A team calls Claude through the Amazon Bedrock `bedrock-runtime` endpoint and routes traffic among Claude Opus 5.6, Claude Haiku 5.5, Claude Sonnet 4.6, and Claude Opus 4.5. It wants thinking titles, which are streamed one-line notes on what Claude is doing while it thinks. The feature is in beta for select models, and each request must send the `thinking-display-titles-2026-12-01` header.

**Step 1: find the right list.** On the Claude API, Amazon Bedrock, Claude Platform on AWS, Microsoft Foundry, and both Claude Models on Google Cloud offerings (Anthropic managed and Google managed), the Messages API beta covers all of the feature's supported models. The `bedrock-runtime` endpoint is treated separately and has two groups.

**Step 2: check the first group.** These models have beta status with no header caveat:

- Claude Fable 5.2, Fable 5.1, Fable 5
- Claude Mythos 5.2, Mythos 5.1
- Claude Opus 5.6, Opus 5.5, Opus 5, Opus 4.8, Opus 4.7
- Claude Sonnet 5.6, Sonnet 5.5, Sonnet 5
- Claude Haiku 5.5

Claude Opus 5.6 and Claude Haiku 5.5 are both here.

**Step 3: check the second group.** Claude Opus 4.6, Opus 4.5, Sonnet 4.6, and Haiku 4.5 are in beta too, with a warning: as Claude 4.6 and earlier models, they might refuse the beta header and return a 400 error.

**Result.**

| Model | Plan on `bedrock-runtime` |
| --- | --- |
| Claude Opus 5.6 | Request titles |
| Claude Haiku 5.5 | Request titles |
| Claude Sonnet 4.6 | Request titles; on a header 400, omit it and use another display value |
| Claude Opus 4.5 | Same fallback as Claude Sonnet 4.6 |